**Group visibility settings across parent and child organizations**

Group visibility settings in Claude Enterprise, which control who can discover a group, share resources with it, and see its members, are configured per organization. An admin who changes them in one organization doesn't affect any other organization. This differs from groups, group membership, and SCIM sync with the identity provider, all of which are managed at the parent organization level and shared across child organizations.